# Design Note: Assumptions to Revisit When Moving from Claude Opus 4.5 to Claude Opus 5.6

Our summarization service calls Claude Opus 4.5 on the Claude API. This note lists four assumptions in the service that depend on that model.

**Thinking.** We size reasoning by hand with `budget_tokens`. That is extended thinking, the manual mode of earlier models such as Claude Opus 4.5. On Claude Opus 5.6, thinking is adaptive: the model chooses how much to think, steered by the effort parameter. It is always on there, as it is on Claude Fable 5.2 and Claude Sonnet 5.6. Claude Haiku 5.5 has adaptive thinking too, without the always-on label. Our tuning work will move from a token budget to effort.

**Effort.** We never set effort, so we receive the default, which is `high` on Claude Opus 4.5. A swap to Claude Opus 5.6 changes the default to `medium`, the same default as Claude Sonnet 5.6 and Claude Haiku 5.5. Claude Fable 5.2 defaults to `high`. We will set effort explicitly.

**Token estimates.** Our capacity sheet assumes about 750k words per 1M tokens, the rate for models before Claude Opus 4.7. The current tokenizer, introduced with Claude Opus 4.7, fits roughly 555k words or 2.5M Unicode characters in 1M tokens. The same documents therefore take about 1.35 times as many tokens by these rough figures.

**Cost.** Per million tokens, we pay $5 for input and $25 for output on Claude Opus 4.5. Claude Opus 5.6 lists $4 and $20, which is 20% lower per token. Higher token counts work against that reduction, so we will measure real jobs before revising the forecast. Overnight jobs can use the Batch API, which takes 50% off input and output.